**New to Claude Platform OAuth: once I hit publish on a Linked billing app, can customers link straight away?**

Publishing isn't normally the last step. Linked billing, a beta feature, lets customers link their organizations to your app, and a new app gets there in stages:

1. It starts in testing, where only the test users you name can link.
2. You prove your domain.
3. You publish the app.
4. Anthropic reviews it.

The app is live only when its status on the Claude Console's OAuth apps page reads **Active**. From then on, any eligible customer can link an organization to it. One exception changes the sequence: if Anthropic invoices your organization for its API usage, your app skips the review.